**I maintain an MCP server whose export tool can return 300,000 characters. Do I need to paginate so the tail isn't thrown away in Claude Managed Agents?**

The tail isn't discarded. Claude Managed Agents (beta) deals with oversized Model Context Protocol (MCP) tool results automatically. Once an output goes past 100,000 characters, which is about 25,000 tokens, it gets written to a file in the sandbox. What the model receives in place of the whole result is a truncated preview along with that file's path, and it can read the complete content from there. Your 300,000-character export is three times the threshold, so it takes this route: preview first, full text available in the file.